**Is the old key header rejected once you upgrade?**

No rejection awaits a request that carries its credential the old way, because the Claude API takes a key in either of two headers. What an upgrade to the Anthropic SDKs or the `ant` CLI for API version `2026-10-21` alters is the client's pick: it used to write `X-Api-Key: <key>`, and now writes `Authorization: Bearer <key>`. Foundry clients in the SDKs are outside this switch, since they go on sending `x-api-key`.